The Mintlify plugin for Claude supports live editing sessions on a user's documentation project. A session begins with the prompt "check out my Mintlify project." Claude responds by authenticating and then opening a preview, in which the user can watch the changes render in real time.